A `<system-reminder>` block is operator text written into a user turn of a Claude API request. It serves as the fallback for a mid-conversation instruction when the Claude model or the platform does not support `role: "system"` messages in `messages[]`. For prompt caching it behaves the same way as the system message would. The tradeoff is trust: because the block is user-turn text, anything that writes to user-visible input can forge it. Where `role: "system"` messages are supported, they are the non-spoofable choice.